**Atlan plugin for Claude Code: how many tools, and are they all on out of the box?**

There are 15 MCP tools in total, and they are not all on from the start. The Atlan plugin, which connects Claude Code to an Atlan data catalog through the Atlan MCP server, enables 12 of its tools by default. The other 3 are available only via feature flags on the tenant. Those three flagged tools cover structured asset search, DSL-based querying and SQL execution.